`skipApprovalsEnabled` is a boolean Claude Desktop managed configuration key that allows "Skip all approvals" mode. It was added in v20.3155.1 (2026-12-24), and its JSON form is:

```json
{
  "workspace": {
    "skipApprovalsEnabled": "<boolean>"
  }
}
```

With v20.10192.0 (2026-12-29), the key began to cover Claude in Chrome in tasks as well. There is an exception for websites: Claude still asks about them in Claude in Chrome unless `autoModeEnabled` is `true` and the model supports Auto mode.